**Can I register `https://203.0.113.10:8443/claude` as my Claude Tag gateway address?**

No. That address has an IP address, a port and a path, and the console rejects all three. A Claude Tag gateway (the service you run between Claude and your internal systems) needs a public HTTPS address with a domain name on the standard HTTPS port, such as `https://gateway.example.com`.

The console also rejects a trailing slash, a private-network name, an Anthropic-owned host, and a cloud token-exchange host.

There is an outbound requirement too. The gateway must be able to reach `https://identity.anthropic.com`, because it fetches Anthropic's signing keys from there to verify Claude's identity tokens.